A backend developer at a logistics company is building an internal admin screen for the team's Claude agents. It needs two basic actions: a button that sets up a new deployment and a table showing the ones that already exist. She wants to know which addresses her code should call.

Both actions belong to the beta Deployments API in the Claude API, and both use the same path. The HTTP method decides what happens:

```
POST /v1/deployments    # Create Deployment
GET  /v1/deployments    # List Deployments
```

Her "new" button sends a `POST` request to `/v1/deployments`, and her table fills itself from a `GET` request to `/v1/deployments`. Neither call has a deployment ID in its path. The IDs appear only in the endpoints that act on one particular deployment.